**Give me the decision rule for fast mode when porting Claude Opus 5.5 code to Claude Fable 5.2. Keep or delete `speed: "fast"`?**

- **Keep it** in Messages API requests where fast mode is listed as available for Claude Fable 5.2 on that platform or hosting option. Re-baseline cost there against fast mode prices. On the Claude API, those are $16 USD per million input tokens and $80 USD per million output tokens.
- **Delete it** on any other platform or hosting option, and in Claude Managed Agents.
- **Claude in Microsoft Foundry is the exception:** delete it and send requests to a `claude-fable-5-2-fast` deployment.

The `fast-mode-2026-02-01` beta header isn't needed, though Claude API requests that still send it keep working.